`$.prompt.submit` and `$.command.run` are the mods API methods a Claude Code mod uses to submit a prompt and to run a command. Either call can still be waiting in the queue when the user stops a running turn, for example with Esc, and Claude Code then drops the queued item. The prompt call resolves with `{ drop: 'the prompt was removed from the queue before it ran' }`. The command call rejects instead, and its error message includes `the command was removed from the queue before it ran`. Nothing repeats either call automatically, so the mod must make it again from a `turn.complete` hook after the user's next input.